# Upgrading a Claude Sonnet 4 coding agent while sessions are still open

Suppose a Python coding agent on the Messages API has long sessions in progress when you change its model from Claude Sonnet 4 to Claude Sonnet 5.6. Work through these steps, which cover changes that don't produce errors.

**1. Let open sessions continue.** Claude Sonnet 5.6 takes over reasoning from Claude Sonnet 5.5 or earlier, which includes Claude Sonnet 4. It also accepts reasoning from Claude Opus 5.5 or earlier and Claude Haiku 5.5 or earlier, and from no other models.

**2. Fix how tool input is read.** Arguments in tool calls can be escaped differently than on Claude Sonnet 4 (or Claude Sonnet 4.5 and Claude Haiku 4.5), so hand-written unescaping is unsafe. Use a standard JSON parser. String values also retain trailing newlines now, and that defeats exact comparisons:

```python
import json

raw = '{"command": "make test\\n"}'
command = json.loads(raw)["command"]

command == "make test"               # False: the value ends in a newline
command.rstrip("\n") == "make test"  # True
```

Strip newlines only where you compare values. File contents may need them intact.

**3. Budget for long sessions.** The context window and output limit of Claude Sonnet 5.6 are larger than those of Claude Sonnet 4. Thinking from earlier turns stays in that context and counts as billed input, so a session with many turns can cost more than it did. The same holds when coming from Claude Sonnet 4.5 or Claude Haiku 4.5.

**4. Use the new ways to steer a session.** With Claude Sonnet 5.6 you can add a system message in the middle of a conversation, such as a rule about which branch to work on. Changing the tools partway through is possible too, as a beta feature.